The `permissions` block of `settings-hipaa.json`, Claude Code's HIPAA settings example in the anthropics/claude-code repository, does three jobs. It blocks five tools that send content off the computer: WebFetch, Projects (file uploads to a claude.ai project), SendUserFile, ShareOnboardingGuide and Artifact. It keeps Claude's own file reads and edits out of credential files and folders. It also removes bypass permissions mode.